# How to give Managed Agents calls one trace name across three languages

Suppose Python, TypeScript and Go services all call Claude Managed Agents (beta), and you want one dashboard label per operation. Normalize every label to the Python spelling.

**Step 1: pass TypeScript names through, with one rewrite.** Method names under `client.beta.*` are identical in Python and TypeScript. The deployment runs resource is spelled differently: map TypeScript's `deploymentRuns.list` and `deploymentRuns.retrieve` to `deployment_runs.list` and `deployment_runs.retrieve`.

**Step 2: translate the Go verbs that change.** Go calls start at `client.Beta.*`, and three verbs use a different word.

| Go | Label |
| --- | --- |
| `New` | `create` |
| `Get` | `retrieve` |
| `StreamEvents` | `stream` |

`client.Beta.Sessions.New` is thus recorded as `sessions.create`, and `client.Beta.Agents.Get` as `agents.retrieve`.

**Step 3: convert compound names.** `McpOauthValidate` becomes `mcp_oauth_validate`. It belongs to `Vaults.Credentials` (label prefix `vaults.credentials`), which has the six vault methods (`create`, `retrieve`, `update`, `list`, `delete`, `archive`) plus this one. The memory paths `MemoryStores`, `MemoryStores.Memories` and `MemoryStores.MemoryVersions` become `memory_stores`, `memory_stores.memories` and `memory_stores.memory_versions`.

**Step 4: validate labels against what exists.** A label outside the real method set signals a mapping bug. Useful checks:

- `agents.versions` has exactly one valid label, `agents.versions.list`, produced in Go by `client.Beta.Agents.Versions.List`.
- `memory_stores` may end in `create`, `retrieve`, `update`, `list`, `delete` or `archive`.
- `memory_stores.memories` allows those endings except `archive`.
- `memory_stores.memory_versions` may end only in `list`, `retrieve` or `redact`, never `delete` or `archive`.